A QA tester named Sofia scrolls through generated workbooks cell by cell, hunting for broken references and divisions by zero. She misses some, and she has nothing that a program could read afterward.

The Excel demo agent, a Claude Agent SDK demo in `excel-demo/agent` of the anthropics/claude-agent-sdk-demos repository, comes with a script suited to this check. The `recalc.py` script belongs to the xlsx skill, the files that give the agent its spreadsheet abilities. Using LibreOffice, it recalculates all formulas in the file it is given, checks for errors such as #REF! and #DIV/0!, and returns JSON with error details. Sofia runs it from the agent folder, optionally adding a timeout in seconds:

```bash
source .venv/bin/activate
python .claude/skills/xlsx/recalc.py <excel_file> [timeout_seconds]
```

Because the result is JSON, her test code can parse it.